**`max_tokens`, `refusal` or anything else: three branches**

`stop_reason` selects the recovery step when a Claude Messages API reply fails a format check in application code. The value `max_tokens` means a `text` block may be absent, so the request is resent with a higher `max_tokens`. The value `refusal` means Claude declined to respond, and retrying on another model is an option. For all remaining values, resend the request or report the failure. A Python outline, where `message` is the response that failed the check:

```python
if message.stop_reason == "max_tokens":
    action = "raise max_tokens and resend"
elif message.stop_reason == "refusal":
    action = "retry on another model"
else:
    action = "resend or report the failure"
```